Each time the warehouse team adds a capability to its tool server, Diego retypes the name, description and parameters into his Ruby chatbot so that Claude knows about it. The two lists keep drifting apart.

With the Ruby `mcp` gem, a connected `MCP::Client` reports the tools of a Model Context Protocol (MCP) server through `tools`, so no manual copy is needed. To see the names:

```ruby
tool_names = @mcp_client.tools.map(&:name)
```

To hand them to Claude, the Ruby MCP client tutorial maps every tool to a hash with three keys:

```ruby
available_tools = @mcp_client.tools.map do |tool|
  { name: tool.name, description: tool.description, input_schema: tool.input_schema }
end
```

Here `@mcp_client` is an `MCP::Client` on which `connect` has been called. Diego deletes his hand-kept list and sends `available_tools` with each call to Claude.